**Six criteria that make an adverse event serious**

One criterion out of six is enough to make an adverse event serious. The six are death, a life-threatening event, a new or prolonged hospitalization, persistent or significant disability, a congenital anomaly or birth defect, and an important medical event requiring intervention. A hospital stay planned by the protocol, an elective procedure or a social admission does not count. Drug trials cite 21 CFR 312.32 and device trials cite 21 CFR 812.3(s). This is the serious adverse event (SAE) definition that Anthropic's clinical-trial-protocol skill, in anthropics/healthcare, prescribes for protocol subsection 8.3.2.